"=== END OF ANSWER … ===" is the bookkeeping line that closes every finished result file in the siege skill of the math-proof plugin for Claude Code. The plan brief, which instructs the judge sub-agent each round, states that this line is not part of the mathematics. The judge must therefore leave it out of anything it splices or quotes from a result file.